A museum audio-guide company is migrating its conversational guide from Claude Models on Google Cloud (Google managed) to Microsoft Foundry (hosted on Anthropic). During long visits the guide condenses earlier galleries and keeps the visitor's last questions word for word, and the developer worries that the move forces a model swap. For this feature, keep-tail compaction in the Messages API, it does not, because the two platforms share one model list.

On both, it is in beta (required beta: `compact-2026-09-04`) for Claude Fable 5.2, Mythos 5.2, Fable 5.1, Mythos 5.1, Fable 5, Mythos 5, Opus 5.6, Opus 5.5, Opus 5, Opus 4.8, Opus 4.7, Opus 4.6, Sonnet 5.6, Sonnet 5.5, Sonnet 5, Sonnet 4.6 and Haiku 5.5. Claude Mythos Preview is on neither. Microsoft Foundry (hosted on Azure) is a separate listing with fewer models.